A helpdesk vendor is building two agents on Claude Managed Agents. The first sorts every new support ticket into a queue. The second reads a particular account manager's inbox and drafts replies. Both call OAuth-protected MCP servers, and the team wonders whether one sign-in method should cover both.

The deciding question is who each agent acts for. The ticket sorter serves no single user, which is the case for workload authorization grants (WAG). With WAG, a beta feature on the Claude API available by request, the agent accesses a supporting MCP server under its own identity and the team stores no secret.

The inbox agent works on behalf of one specific person. For that agent, the team stores the account manager's own token in a vault, the Managed Agents resource that holds credentials, and leaves WAG out of it.